**A Skill upload refused for lack of storage space**

If an organization has used up its file storage quota, uploading a new Skill to the Claude API does not go through. The remedy has two steps in order: remove files to free space first, and send the upload again afterward. A caller of `POST /v1/skills` recognizes this situation by an HTTP 400 response whose `error.details.error_code` is `storage_quota_exceeded`.